**The docx skill's editing workflow**

The editing workflow of the docx skill in Anthropic's claude-agent-sdk-demos repository has four steps. Claude first reads `ooxml.md` in full. It then unpacks the Word file:

```bash
python ooxml/scripts/unpack.py <office_file> <output_directory>
```

Next it creates and runs a Python script that uses the Document library, the skill's Python library for OOXML manipulation. Finally it packs the edited directory into the final document:

```bash
python ooxml/scripts/pack.py <input_directory> <office_file>
```